**Decision guide: Zoom raw recording away from the desktop**

Raw recording gives a developer the unprocessed audio and video frames of a Zoom meeting or session. The Raw Recording guide in the Zoom plugin, a partner-built Claude plugin in Anthropic's knowledge-work-plugins repository, lists the usual reasons to want it: transcription bots that attend meetings, custom recording pipelines, media archival solutions, and AI/ML processing such as summarization and sentiment analysis. When such a project targets a phone or a browser, the guide attaches limits.

**If the app runs on iOS,** expect raw data access to be more limited than on desktop. Video comes through a `ZoomVideoSDKVideoCanvas` whose delegate implements `onRawDataFrameReceived(_ pixelBuffer: CVPixelBuffer)`. The guide warns that battery consumption is higher and that app performance may be affected, and it does not recommend this route for long recordings.

**If the app runs on Android,** the battery and performance concerns are the same as on iOS. Raw video is reached by calling `setDelegate` on a `ZoomVideoSDKVideoCanvas` and passing a `ZoomVideoSDKRawDataPipeDelegate`, whose `onRawDataFrameReceived` is given YUV frames as `ZoomVideoSDKVideoRawData`. The guide's suggestion is to consider cloud recording instead for mobile apps.

**If the product runs in a browser,** the Zoom SDK offers no native raw recording at all. The guide gives two steps for this case. The first is to record with a third-party browser recording solution. The second, flagged as important, is to call the recording API, which triggers the "This meeting is being recorded" notification needed for compliance.